Two reviewers at an aquarium split a water-quality folder for Claude between them. One approved the part that reads tank logs from disk, and the other approved the part that posts a summary with `curl`. Neither saw the whole picture.

The folder is an Agent Skill, and the enterprise review checklist asks for a complete list of what it instructs Claude to run: all bash commands, all file operations and all tool references. Building that inventory in one place puts the file reads and the network call side by side.

That pairing needs its own judgment. When a single Skill uses file-read tools and network tools together, reviewers consider the combined risk rather than scoring each alone. A related checklist step looks for instructions that read sensitive data and then send it externally, so the reviewers trace which files are read and where the `curl` request goes.